Months after locking Claude's Slack settings, a team building warehouse-inventory software finds that Claude can reach a repository nobody added through their scripts. They had assumed the lock froze everything.

Claude Tag read-only mode refuses most manual changes in claude.ai and Slack, but it allows some changes to Claude Tag Bundles, which give Claude access to things such as repositories. People can therefore still widen Claude's access while the mode is on.

The remedy is a drift check in the pipeline, meaning the scripts or Terraform configuration calling the Claude Tag API. For every Bundle, have it compare these against what it set:

- repositories
- plugins
- credentials
- domains

This check catches some of the allowed changes, not necessarily all. The Claude Tag API is in beta, for Claude Enterprise organizations only.